**Q: Can my host app turn on `allowManagedModsOnly` itself through the Claude Agent SDK for TypeScript, and would that override whatever the administrator configured?**

Your host can supply it, but it won't override the administrator. Version 0.3.328 of the SDK added support for `allowManagedModsOnly`, an option of the policy plugin, in the `managedSettings` that a host supplies.

An administrator's managed settings still win over the host-supplied value. If your host's `managedSettings` and the administrator's managed settings disagree about the option, the administrator's choice is the one that applies. Use SDK 0.3.328 or newer, because support for the option in host-supplied `managedSettings` began with that release.